**Q: If `awsCredentialExport` hangs, will Claude Code just sit there forever? It did that to me once.**

Older versions did wait forever, so your experience matches the earlier behavior. Claude Code 2.1.332, released November 25, 2026, changed `awsCredentialExport` to time out after 10 minutes. A stuck credential export now ends at that limit instead of waiting indefinitely. The limit also means that an export which legitimately runs long has to finish within 10 minutes. To see whether your installation includes the change, check the version:

```
claude --version
```